**The only sample send-to-user tool I found is in the Prompting Claude Fable 5 guide. I'm on a different model, so it's useless to me?**

You can use it: that sample isn't specific to Claude Fable 5. A send-to-user tool lets Claude message the user during async tool calls on the Claude API. For Claude Opus 5.5 and Claude Sonnet 5.5, each model's prompting guide covers user-facing progress updates.

A second measure is answering calls to `wait`, Claude's tool for waiting on async results, with the recommended text, such as `A result arrived.` That also makes it more likely that your application gets Claude's reply or report, though it helps less on Claude Fable 5 than on the other models. Even with both, Claude can still write text and then call `wait`.